**`sources.reply_mode` in `anthropic_beta_claude_tag_slack_workspace`**

`sources.reply_mode` is a read-only attribute of the `anthropic_beta_claude_tag_slack_workspace` data source in the Anthropic Terraform provider, which is in public beta. The data source describes a Slack workspace that an organization has connected. Its `sources` attribute records, for each setting, the settings level that the value in `settings` comes from, and `sources.reply_mode` does this for `reply_mode`. It has six nested members, all read-only:

```
sources.reply_mode.default
sources.reply_mode.slack_channel
sources.reply_mode.slack_default
sources.reply_mode.slack_grid_channel
sources.reply_mode.slack_parent_channel
sources.reply_mode.slack_workspace
```